# Checklist: building the next request in a Claude Messages API conversation

The Messages API (`POST /v1/messages`) supports stateless multi-turn conversations, so the client supplies the prior turns in `messages` on each call. Cache diagnostics compare a request with the one named by `diagnostics.previous_message_id` and report in `diagnostics.cache_miss_reason` why the prompt cache could not fully reuse its prefix. The checks below map common client habits to the reason types they produce.

- [ ] **Record the reply as an assistant turn.** The `role` of a returned Message is `"assistant"` in every case.
- [ ] **Append instead of rewriting.** When an earlier entry of `messages` differs while `model`, `system` and `tools` match, the reason type is `messages_changed`. That type describes a change to earlier entries, as opposed to entries only being added at the end.
- [ ] **Keep the tool list steady, order included.** Adding, removing or reordering tools makes `tools` differ, which is reported as `tools_changed`.
- [ ] **Leave `system` alone between turns.** A `system` value that differs from the previous request's is reported as `system_changed`.
- [ ] **Watch `speed` as well as `model`.** A difference in either one is reported as `model_changed`, so that type can appear even though the model name stayed the same.
- [ ] **Return paused responses unedited.** A `stop_reason` of `pause_turn` means the API paused a long-running turn. The way to continue is another request that sends the response back as-is.

A reordered tool list might yield this response fragment, with an illustrative token count:

```json
{
  "diagnostics": {
    "cache_miss_reason": {
      "type": "tools_changed",
      "cache_missed_input_tokens": 4100
    }
  }
}
```